Keepers at a zoo record animal feedings in a desktop program, and a TypeScript developer has been asked to let Claude do the data entry. Her task list opens with two chores: decode every kind of click and keystroke request, then assemble a correctly shaped reply for each.

The Claude API SDKs for TypeScript and Python include a computer toolset class that covers both chores, and it is the recommended starting point for computer use in those languages. The class parses each action and builds its result.

The class is in beta. That status differs from the underlying computer toolset, `computer_toolset_20260801`, which is GA and needs no beta header. Computer use also remains a client-side tool: her application provides the desktop and executes the actions, inside a sandbox such as a dedicated virtual machine or container with minimal privileges.